When a GoHighLevel user wonders whom they forgot to answer, who is still waiting, or which messages remain unanswered, it helps to see each waiting lead with its last message and the length of the wait. In MakeBox's Lead Follow-Up for GoHighLevel plugin, the skill that produces this is `find-waiting-leads`.